**New to this cluster. Where can I read which session a `Terminating` sandbox pod was working on, and what if the logs come back blank? It's self-hosted Claude Managed Agents.**

Start by listing the sandbox pods together with their nodes:

```bash
kubectl -n cma get pods -l anthropic.com/role=sandbox -o wide
```

For each pod that shows `Terminating`, search the `fetch` container's log for the session ID, replacing the example pod name with the real one:

```bash
kubectl -n cma logs cma-sandbox-x7k2p -c fetch | grep "assigned session"
```

When that prints nothing, add `--previous` after `fetch`:

```bash
kubectl -n cma logs cma-sandbox-x7k2p -c fetch --previous | grep "assigned session"
```

A pod that shows no ID even then should be treated as belonging to the session that you're trying to stop.